Two administrators at a logistics firm edit the same list of permitted network addresses. Aiko used to post "hands off, I'm editing" in team chat so that she and Sam wouldn't overwrite each other.

The Replace IP Allowlist endpoint of the Claude API (`POST /v1/organizations/ip_allowlist`) has a check for this. Each request sends `ip_ranges_version`, the version string from the read or replace that the change is based on. Suppose Sam changes the list after Aiko reads it. If her request would change the list, nothing is saved and she gets `409` with the error code `ip_allowlist_version_mismatch`. She then reads the list again, reapplies her change to it, and sends the new version.

The IP Allowlist API is in beta for Claude Enterprise and Claude Console organizations and requires the header `anthropic-beta: admin-ip-allowlist-2026-10-22`.